# Getting started with Zoom RTMS: the order the zoom-rtms skill sets out

Zoom Realtime Media Streams (RTMS) gives a backend live access to media from Zoom meetings, webinars and Video SDK sessions. The `zoom-rtms` skill, a reference skill in the partner-built Zoom plugin of the anthropics/knowledge-work-plugins GitHub repository, tells newcomers to work through six steps in this order.

1. **Run the preflight checks.** These are in `RUNBOOK.md`, and the skill puts them ahead of everything else.
2. **Learn the architecture.** `concepts/connection-architecture.md` explains the two-phase WebSocket design, in which a Signaling connection is paired with a Media connection. It also covers why RTMS doesn't use bots.
3. **Pick an approach.** You can use the `@zoom/rtms` SDK, which the skill recommends (`examples/sdk-quickstart.md`), or implement the raw WebSocket protocol yourself (`examples/manual-websocket.md`). The skill names the SDK as the fastest way to get meeting transcripts and sends developers who need full protocol control to the manual guide first.
4. **Follow the lifecycle.** `concepts/lifecycle-flow.md` traces the sequence Webhook -> Signaling -> Media -> Streaming. A webhook here is the event that Zoom sends to your backend to announce that an RTMS stream has started.
5. **Configure media types.** `references/media-types.md` covers the five kinds of data that can be set up: audio, video, transcript, chat and screen share.
6. **Troubleshoot.** `troubleshooting/common-issues.md` deals with connection problems, duplicate webhooks and missing data.

Steps two and four describe the same design from two angles. The architecture guide names the two WebSocket connections, and the lifecycle guide shows where they fall, with Signaling coming after the webhook and Media coming after Signaling.